**Troubleshooting: `Error editing file` repeats in a worktree-isolated Claude Code session**

**Symptom.** Claude tries to edit a file in a session isolated in a worktree, or in a worktree-isolated subagent, and the conversation shows a brief `Error editing file` line with no explanation.

**Step 1: read the full text.** Open the transcript view with `Ctrl+O`. If the message starts with `This write was blocked because the path is spelled in a form that cannot be safely resolved`, it came from the worktree-isolation guard, the check that keeps isolated work from reaching the shared checkout. When the blocked operation is a command, the message is already in the command output. It gives the same cause for the working directory and finishes with `re-run the command from its direct symlink-free path`.

**Step 2: identify the path form.** The guard couldn't resolve the path to a single verifiable location. The message lists example causes:

- a symlink storing a raw dot segment
- a network-share or device-namespace shape
- an ancestor directory that can't be read

**Step 3: let Claude retry.** You usually need to take no action, since the whole message is delivered to Claude as a tool error and Claude repeats the operation using the direct, symlink-free path.

**Step 4: step in if the same file is blocked again.** The likely cause is a committed symlink whose target includes `..`:

```text
docs/current -> ../README.md
```

Here `docs/current` is the link and `README.md`, one directory above `docs`, is the real file. Tell Claude to edit `README.md` by its real path instead of writing through `docs/current`.